**Removal of the "(research preview)" label in Claude Code 2.1.304**

The words "(research preview)" used to appear as a label in the title of one Claude Code dialog when the model was Opus 5.5. As of version 2.1.304, users on Opus 5.5 see that title without the label. The dialog in question is the one opened by the `/fast` command.